Omar runs a personal research agent from one project folder, one conversation at a time. A colleague told him he must save an identifier after every run to keep the thread going, and he wonders whether that is true for his setup.

The Claude Agent SDK offers two options that reopen an existing session, the saved conversation history, and add to it. They differ only in how they locate it. Continue looks up the most recent session in the current directory, so there is nothing to store, and it suits an app like Omar's that runs one conversation at a time. Resume takes a specific session ID, which the developer has to track. Omar can set `continue_conversation=True` in Python or `continue: true` in TypeScript and skip the bookkeeping. He would switch to `resume` once he needs a particular session rather than the latest one.